In her second week as a support agent at a payroll software company, Mei has three threads open: a question that has gone unanswered, a critical issue, and an ordinary one. She is unsure how often to write on each.

A follow-up cadence, meaning a schedule of when to check back, is part of the `/draft-response` skill in the customer-support plugin of Anthropic's knowledge-work-plugins repository. For an unanswered question, it sets follow-up at 2-3 business days. For an open support issue, the timing depends on severity: daily until resolved if the issue is critical, and every 2-3 days if it is standard.

Mei therefore writes on the critical ticket each day until it is resolved, returns to the standard ticket every 2-3 days, and waits 2-3 business days before following up on the unanswered question.